**"message not delivered" with `users:read`**

The Claude Tag error "message not delivered: Claude can't check this channel for guests because the Slack app is missing a permission (users:read); a workspace admin must reinstall Claude to grant it." is the underlying error when the missing `users:read` permission stops Claude while it is posting a message, as opposed to replying. People in Slack see no fixed message in this case. Claude relays the error by describing the problem in its own words.